**Q: After upgrading `ant`, my script that passes `--profile staging` errors out, even though `ANTHROPIC_API_KEY` is set. I never logged in to that profile on this machine. Bug?**

That is the expected behavior from version 2.17.0 of Anthropic's `ant` CLI. A request made with `--profile <name>` fails when the profile doesn't exist or isn't logged in. Your exported key doesn't rescue it, because the flag also makes the request ignore `ANTHROPIC_API_KEY`, `ANTHROPIC_AUTH_TOKEN` and `ANTHROPIC_BASE_URL`.

The exception is a credential passed with `--api-key-stdin` or `--auth-token-stdin`, which lets the request proceed. So you can make sure the `staging` profile exists and is logged in, supply the credential through one of those flags, or drop `--profile` so that the exported key applies.